**Checking SKILL.md before handing over a generated skill**

Before a newly generated company data skill reaches the user, its SKILL.md file should carry complete frontmatter, with both a name and a description, and its navigation section should link to the skill's reference files. Claude is told to confirm both points prior to delivery. They are items on the Quality Checklist of data-context-extractor, the skill that produces company-specific data analysis skills as part of the data plugin in Anthropic's anthropics/knowledge-work-plugins repository.